**Is there a short list of things that wreck prompt caching partway through a Claude API agent session? I'd rather design around them now than discover them later.**

Plan for three. Each one invalidates the prompt cache when done mid-session, and each has a substitute that leaves the cached prefix alone:

- **Editing the system prompt.** Append a `{"role": "system", ...}` message to `messages[]`. This needs a model that supports mid-conversation system messages; other models take a `<system-reminder>` text block in the user turn.
- **Switching models.** Keep the main loop on one model and spawn a subagent, a separate agent for the sub-task, on the cheaper model.
- **Adding or removing tools.** Use tool search, which discovers tools dynamically and appends their schemas without swapping out existing ones.